`/focus` toggles the focus view in Claude Code. That view shows only your last prompt, a one-line tool-call summary with edit diffstats, and the final response. In the terminal, `/focus` requires fullscreen rendering and stays in effect across sessions; setting `viewMode` in settings overrides it. From a Remote Control client, it lasts for the current session only and requires Claude Code v2.1.281 or later.

```
/focus
```